# Case Study: A Catalog Assistant's Cleanup Job

A retailer's assistant, built on a Claude API model with preserved thinking, discusses product photos and calls an inventory tool. Preserved thinking means that a replayed `thinking` block verifies only while the conversation before it stays unchanged. To keep requests small, the team added a job that tidied stored conversations between turns. It did four things.

| What the job did | Why it breaks the check |
|---|---|
| Cut old inventory `tool_result` text | `tool_results_rewritten` (`blocks_modified`) |
| Replaced early photos with placeholders | `media_stripped` (`blocks_removed` / `blocks_modified`) |
| Converted `url` photos to base64 | moving an earlier block off a `url` source is an edit |
| Deleted a run of older turns | a shortening of the history |

With all four landing together, the diagnosis read `unknown` with kind `blocks_removed`. The API uses that pattern (also with `blocks_replaced`) for a shortening it doesn't name more specifically or for several edits at once. The attribution line `messages[i..j] removed` from `prefix_diff.py`, the request-comparison script, identified the deletion, which calls for a truncation or compaction fix such as server-side compaction or context editing.

The other three moved to the moment of first send. Inventory output is now bounded before Claude receives it, and any client-side prune waits for a declared boundary and runs as a pure function of the growing history. Photos are downscaled at ingestion. Those discussed across turns go out as base64 or a `file_id` from the first request, with `file_id` reserved for bytes that would drift.

One limit remained: a cap on shopper uploads in user turns. The team strips deterministically to cap-minus-headroom and accepts each crossing as an edit.